Noor's game studio keeps its Claude Code plugins in a repository that only employees can clone. As a new tools programmer, she searches for a login option or a place to enter a password.

She needs no special command. A private marketplace, meaning a plugin catalog in a repository that takes credentials to clone, on GitHub or any other git host, is added exactly like a public one. In a session she uses `/plugin marketplace add`, and in the shell:

```bash
claude plugin marketplace add your-org/plugins
```

Claude Code clones the repository with the git credentials already on Noor's machine and never prompts for any, so her access has to be in place first. Those same credentials are used later by `/plugin install`, `/plugin marketplace update`, and `claude plugin update`.